`ifPresent` links the two `text()` calls needed to read a reply in the Anthropic Java SDK. The first, `contentBlock.text()`, is called on each block from `message.content()`, and `ifPresent` runs its lambda only for blocks that hold a text block. The second, `textBlock.text()`, is called inside the lambda and gives the words to print. Here `message` is the `Message` returned by the Claude API, and `System.out.println` suits JDKs earlier than 25.

```java
message.content().forEach(contentBlock ->
    contentBlock.text().ifPresent(textBlock -> System.out.println(textBlock.text())));
```